A museum's audio-guide chatbot uses Claude Sonnet 5.6 and reads exhibit details from a remote MCP tool server. Curators change that server's tools during opening hours, and ongoing visitor chats then hit 400 errors. The usual remedy, beta `mcp-client-2026-09-15`, is offered on the Claude API and Claude Models on Google Cloud (Anthropic managed), but the museum runs on a different platform.

With the beta MCP connector, a change to a server's tools counts as a history edit on Claude Opus 5.6, Claude Sonnet 5.6, Claude Fable 5.2 and Claude Mythos 5.2. On platforms without the pinning beta, multi-turn code sets:

```
thinking.block_binding.prefix_mismatch_behavior: "drop_block"
```

This setting drops the affected thinking blocks, which are the reasoning blocks from Claude's earlier turns. It needs beta `thinking-binding-controls-2026-08-01`, so the developer first confirms that the museum's platform offers that beta.